A Managed Agents session on Claude Platform (a beta feature) outlives the outcome it was given. An outcome is a defined end result that a grader evaluates against a rubric, possibly over several iterations. After the last of those evaluations, two uses remain open. The developer can carry on with the session as a conversational session, or can start a new outcome by sending a `user.define_outcome` event. The session keeps the history of the prior outcome.